Claude Managed Agents, a beta feature with the header `managed-agents-2026-04-01`, lets a client steer a session with async tools before the agent's work finishes. While the agent's scripts and tool calls are still open, the client can send the agent a message, ask it for a report, end work early, or reconnect to the session. All of these tasks assume two things already exist: a session, and a client that answers that session's tool calls.